**Finding C++ code for messaging between Zoom Video SDK participants**

A Windows developer who wants participants in a Zoom Video SDK session to send each other custom commands has two places to look. Full working C++ code appears in the Zoom plugin within Anthropic's knowledge-work-plugins repository (folder `partner-built/zoom-plugin`), on the Windows example page titled "Command Channel". That page also names an official sample: the GitHub repository zoom/videosdk-windows-rawdata-sample contains it under the name `VSDK_CommandChannel`.